**Virtual Machine Platform and Cowork in Claude for Government**

Virtual Machine Platform is a Windows feature that Cowork needs, and some of Claude Desktop's features use a virtual machine. Before a Claude for Government rollout, enable it on every Windows device and restart each one. A readiness check, downloadable from the Claude for Government documentation, can be run on a single device to confirm that its hardware model is able to run the virtual machine.